Sub-classifiers handle the second stage of an example two-level ticket router built with Claude. A top-level classifier first places the ticket in one of three broad categories, and the sub-classifier for that category refines the result. Sample paths include:

- "Technical Issues" refined to Network Connectivity
- "Billing Questions" refined to Refund Requests
- "General Inquiries" refined to Order Status

Each broad category can have its own sub-classifier.